**Q: Our agents produce way more code than our team can read line by line, and reviews are piling up. Does Anthropic have any advice for keeping review moving without dropping it entirely?**

It does, under the heading "Review at agent speed" in its webinar "How Anthropic secures its agents." Anthropic recommends three practices. Code should be tiered by risk. Review agents that are narrow and independent should be run on it. Human review should be saved for what matters most. The advice comes from a company that says Claude writes most of the code it merges in its own engineering.